Restoring a laptop backup takes a long time, and an IT helpdesk assistant has only a home-made `check_restore` tool for following the job. Once the restore is underway and the employee has been told, nothing useful is left to do except look again.

The wait tool of async tools on the Messages API (Claude Opus 4.8 and newer) exists for this gap. Without it, Claude could only check on the work again and again or end its turn with nothing to say. With it, Claude calls `wait`, and the application leaves that call unanswered until the restore finishes:

```json
{ "type": "wait_20261101", "name": "wait" }
```

Waiting isn't the only outcome. When Claude has a report or an answer for the employee, it can say it and end its turn. The application's loop has to keep going then, and it sends the restore's result in a new `user` message.